A new paralegal at a medical device maker notices that the legal team's internal notes carry a banner at the top. He wonders whether the same banner belongs on the record of last week's board meeting that the directors will receive.

Under the board-minutes skill in Anthropic's corporate-legal plugin, it does not. The banner is the work-product header, a marking the plugin places on the legal team's working material. The skill states that "The minutes themselves are a corporate record, not privileged," and for that reason it tells Claude not to apply the work-product header to the minutes as circulated.

The rule covers only the minutes. The drafting notes, placeholder flags and review checklist that accompany the draft are treated as work product and do get the header. The copy he prepares for circulation should contain the minutes without it.